`TODO(port):`, `PERF(port):` and `BUG(port):` are the greppable markers that the Claude Code Migration Kit's RULEBOOK.md template requires on every deferred decision. A fourth, `SAFETY:`, goes on every use of the escape hatch, the one sanctioned outlet for translations that can't be expressed safely. The markers are the queue for later steps of the migration, so the template says the format "is load-bearing, do not vary it."